Not every organization can begin the AWS KMS setup for Claude's customer-managed encryption keys (CMEK) right away. A glance at the Claude Console sidebar comes first, because organizations seeing **Account managed by AWS** there use the separate Claude Platform on AWS procedure instead. For the rest, CMEK must already be enabled for the organization, the Compliance API must be switched on, and Anthropic must have approved the organization for Access Transparency.